**Zod 4 APIs used with MCP TypeScript SDK v2**

Zod 4, the schema library version that v2 of the MCP TypeScript SDK uses, replaced some Zod 3 APIs. `z.strictObject({...})` takes the place of `.strict()`, and `z.enum(MyTsEnum)` takes the place of `z.nativeEnum`. The functions `z.email()`, `z.url()` and `z.uuid()` replace `z.string().email()` and similar calls. The mcp-builder skill's v2 guide shows the first two forms in its search schema:

```typescript
const SearchInput = z.strictObject({
  response_format: z.enum(ResponseFormat).default(ResponseFormat.MARKDOWN)
    .describe("'markdown' for readable text, 'json' for structured data")
});
```